# Reference Sheet: Capacity Limits in Claude Managed Agents

Claude Managed Agents, Anthropic's hosted harness for long-running agent work, enforces limits at several levels. The figures here come from the `cma-primitives.md` inventory in the `anthropics/launch-your-agent` repository, refreshed on 2026-09-21. The live public docs take precedence if they have changed.

**Per organization.** Create endpoints accept 300 requests per minute and read endpoints accept 1,200. Those API limits are not the only ones, since organization spend limits and tier rate limits also apply. Scheduled deployments, which start sessions on a cron schedule, are capped at 1,000, with more available by contacting support.

**Per agent.** An agent can declare up to 20 MCP servers, each paired with a `mcp_toolset` tool entry.

**Per session.** A session is one running instance of an agent. It can use 500 skills and mount 500 files. Each uploaded file is attached with a `resources[]` entry of the form `{type:"file", file_id, mount_path}` and shows up read-only beneath `/mnt/session/uploads/`. Sandbox state is kept for 30 days, counted from sandbox creation.

**Per outcome.** An outcome gives a session a self-grading stop condition. Its `max_iterations` value defaults to 3 and cannot exceed 20.

| Item | Limit |
|---|---|
| Create requests | 300/min per org |
| Read requests | 1,200/min per org |
| Deployments | 1,000 per org |
| MCP servers | 20 per agent |
| Skills | 500 per session |
| Files | 500 per session |
| `max_iterations` | Default 3, max 20 |
| Sandbox state | 30 days from creation |